A product manager at a tutoring startup sees output tokens climbing on the Claude API. Students ask brief questions, yet the answers run to several paragraphs, and he wonders who decides the length.

Claude decides when to stop generating. Managing output tokens is therefore mostly about handing the model tighter constraints, and each goal has its own lever.

For shorter visible answers, the team specifies the exact output shape in the prompt, ideally with an example. For fewer tokens spent reasoning, meaning shorter thinking blocks and fewer exploratory tool calls, the lever is effort. The `max_tokens` parameter is only a backstop: the model never sees it, and a response that reaches it is cut off mid-thought with `stop_reason="max_tokens"`. Since the complaint concerns long visible answers, the team starts with the prompt.